# What a Claude Code mod can put on screen

A Claude Code mod builds its interface from elements. An element is one piece of interface, such as a piece of text, a box, a button or a field. A few elements format content for you, so a mod can hand over Markdown, source code or a diff instead of styling each line itself.

The elements fall into five groups by purpose:

| Purpose | Elements |
|---|---|
| Show text | `Text`, `Markdown`, `Link` |
| Show code and changes | `Code` |
| Arrange elements | `Box` |
| Take input | `Button`, `Input`, `Select` |
| Draw pictures | `Raster`, `Svg`, `Image`, `Client` |

The first group has three members because words reach the screen in three situations. When the mod decides on the styling, it uses `Text`. When the content arrives already formatted, it uses `Markdown`. When the thing to show is a URL, it uses `Link`.

One place a mod draws these elements is a pane, and a pane takes one of two shapes. In a wide fullscreen terminal, it is a sidebar beside the transcript. In any other case, it is a framed region above the prompt. A mod that opens a pane can therefore be seen in either position, depending on the user's terminal.

Elements are written as JavaScript function calls that take an object of props, and they can nest. The smallest example is a single unstyled line:

```javascript
Text({ children: ['Plain text'] })
```